List Workspace Rate Limits is an endpoint of the Claude API's Workspaces group, under the `/v1/organizations/workspaces` path. It uses the `GET` method and lists a workspace's rate limits. The path has one parameter, `{workspace_id}`, which identifies the workspace whose limits are listed, followed by the `rate_limits` segment.

```
GET /v1/organizations/workspaces/{workspace_id}/rate_limits
```